**Q: The AWS Context plugin is read-only, right? Lookups and nothing else?**

No, retrieval is only one of three capabilities named for it. The Claude marketplace listing for AWS Context, the plugin that Amazon Web Services makes to ground coding agents in an organization's knowledge, describes them this way: "retrieve from your agent context graph, correct or extend it, and record sessions." The first is the lookup you have in mind, pulling information from the organization's agent context graph. The second changes that graph, either by fixing what it holds or by adding to it. Recording sessions is the third. By the listing's own account, then, AWS Context writes as well as reads.